Before estimating the work on a genealogy research assistant, a freelancer wants to know which ready-made abilities will need execution code from him and which will not.

Anthropic's tools on Claude Platform fall into two groups that answer this. Server tools run on Anthropic's infrastructure, and there are six: web search, web fetch, code execution, advisor, tool search and the MCP connector. Client tools come with an Anthropic-defined schema but are executed by the developer's application, and there are also six: memory, bash, text editor, computer use, browser use and wait.

His plan calls for searching the web, opening record pages, keeping notes and editing family-tree files. Web search and web fetch run at Anthropic. Memory and the text editor belong in his estimate, because his application handles their execution. All four are declared in the `tools` array.